When an architect presents drawings from her screen, the firm's Windows review app should follow along, resize its viewer, and show a notice if presenting never starts. Dmitri is coding that behavior and needs to know what each event hands him.

The Zoom Video SDK for Windows has four share callbacks in `IZoomVideoSDKDelegate`, its C++ event interface. The Windows API reference in the Zoom plugin of Anthropic's knowledge-work-plugins repository shows that three of them take the share helper, a user and an `IZoomVideoSDKShareAction*`: `onUserShareStatusChanged`, `onShareContentChanged` and `onShareContentSizeChanged`. The failure callback, `onFailedToStartShare`, takes only the helper and the user, so Dmitri's notice cannot depend on a share action.

```cpp
virtual void onUserShareStatusChanged(IZoomVideoSDKShareHelper* pShareHelper,
                                     IZoomVideoSDKUser* pUser,
                                     IZoomVideoSDKShareAction* pShareAction) = 0;
virtual void onShareContentChanged(IZoomVideoSDKShareHelper* pShareHelper,
                                  IZoomVideoSDKUser* pUser,
                                  IZoomVideoSDKShareAction* pShareAction) = 0;
virtual void onShareContentSizeChanged(IZoomVideoSDKShareHelper* pShareHelper,
                                      IZoomVideoSDKUser* pUser,
                                      IZoomVideoSDKShareAction* pShareAction) = 0;
virtual void onFailedToStartShare(IZoomVideoSDKShareHelper* pShareHelper,
                                 IZoomVideoSDKUser* pUser) = 0;
```